Requirements in financial analysis evolve rapidly with market conditions, and teams may adjust an agent's behavior for a new regulation, a change in the market or a different investment strategy. Anthropic's financial services guide says such adjustments can be made without rebuilding infrastructure when using Strands Agents, an open source SDK whose model-driven architecture it considers particularly suited to this kind of work.